Some work needs background knowledge present in every Claude conversation, separate contexts for different initiatives, or a tone, perspective or approach specific to one effort. Teams may also want shared knowledge and conversation history, which Anthropic offers on Team and Enterprise plans. For each of these needs, Anthropic's March 5, 2026 guide "Skills explained" points to Projects, the Claude workspaces that keep their own chats and knowledge base.